**What the server goes on when it evaluates your tool**

For a tool that you define and run yourself, the Claude Managed Agents server leans on two pieces of text you wrote: what the tool is called and how it is described. Spell out the tool's effect in that description. A tool called `add_ticket_note` can be described as "Add an internal note to one support ticket and return the note ID." This guidance applies to custom tools set to `{"type": "auto"}`, the beta permission policy in which the server chooses between allowing a call, denying it and asking you.